A Claude Tag direct message (DM) gives Claude three sources to work from. The first is your daily tools, meaning your calendar, email, and files, reached through your own connectors. The second is information across the workspace: any public channel, by search, when you name it. The third is anything you bring into the conversation yourself, such as file attachments, images, or text pasted into the thread.